**Q: Am I right that Anthropic's nonprofit webinar on moving beyond chat says shifting even one workflow is what sets the high-value teams apart?**

Yes, that matches its claim. In "Claude for Nonprofits: Moving Your Workflow Beyond Chat," Anthropic states that the nonprofit teams getting outsized value from Claude have moved at least one workflow past chat. Moving past chat here means adding a Project, a Skill or a Connector, for example a Project that holds a team's grant context. Among its listed learning goals, the webinar sets out to explain why work done in chat doesn't compound and what changes the moment one of those three is added.